`[]anthropic.BetaTool` is the type of the first argument to `client.Beta.Messages.NewToolRunnerStreaming` in the Claude API Go SDK. The slice lists the tools that the streaming tool runner, a beta feature, runs when Claude calls them. It stands apart from the request params, which arrive in the second argument inside `anthropic.BetaToolRunnerParams`.

```go
// tools is a []anthropic.BetaTool
runner := client.Beta.Messages.NewToolRunnerStreaming(
    tools,
    anthropic.BetaToolRunnerParams{BetaMessageNewParams: params, MaxIterations: 5},
)
```